Inference hooks, a Claude Enterprise feature, act inline, before inference runs. When a user submits a governed prompt, meaning one that belongs to the user's conversation or session, Anthropic sends the transcript to the organization's AI security server and waits for its verdict before the model starts. That server is an HTTPS service operated by the organization or its security vendor. The Compliance API has different timing: it acts after the fact, retrieving records of what has already taken place.